**Q: We won't deploy the whole published EFS template, I promise. We only want to lift the trust policy out of it and paste it into roles we define ourselves. That's safe, right?**

No, leave the trust policy where it is. The published copies of the Amazon S3 setup files for Enterprise Frontier Safeguards (EFS), both CloudFormation and Terraform, show `o-xxxxxxxxxx` where Anthropic's AWS organization ID belongs. The warning on those copies covers two things: deploying them and copying a trust policy from them. A setup built from the copies fails **Test setup**. Both files open with a header that explains how to deploy, but those instructions don't make the copies usable. For a customer-held bucket, have the customer run the file from the **Connect storage** dialog box's Create in AWS step.